When automated review feedback in anthropics/claude-cookbooks has to point to a place in a Jupyter notebook, it is supposed to identify the cell by a piece of the code inside it rather than by the cell's number. A reviewer following this rule writes something like "in cell with `data = pd.read_csv(...)`". Claude receives this instruction from the guidelines in `.claude/commands/review-pr-ci.md`, the file behind the `review-pr-ci` command.